**Returned page content is request content**

Once your application sends a screenshot, page text or tab state back to Claude, that material is API request content, handled under the standard retention policy unless you have a zero data retention (ZDR) arrangement. Downloads, uploaded files and the session itself stay where your browser runs. This split describes the browser use tool, `browser_toolset_20260801`, which is ZDR eligible subject to restrictions on Covered Models.